**What order do things go in for a no-gap MCP tunnel change on Docker Compose?**

*New to this. I know it involves two Compose projects for our Claude Enterprise tunnel, but what starts and stops when?*

Once your install meets the method's four conditions, follow five steps in this order:

1. Make the change.
2. Start the new proxy (`mcp-proxy`) in a second Compose project.
3. Start the new tunnel client (`tunnel-client`).
4. Test the new project with tool calls from Claude.
5. Stop the first project.

Run every step in the install's deployment directory, and use one shell from beginning to end. Step 2 records the two project names in the shell variables `OLD` and `NEW`, and the commands in later steps read them. Steps 2 through 4 each include a check that must pass before you continue.